**What archiving does to a run's status**

Archive the session of a successful run and the run is relabeled **Cancelled**, which signals no failure and calls for no edit to the task. Timing matters, though: a session archived before its run started counts as **Failed**, the same status given to sessions that stop unexpectedly or end on an error. These two outcomes belong to runs of Claude Code cloud scheduled tasks, previously called routines, which are in research preview.